### How do I find cloud sessions that changed since my last check?

**Q:** Beginner here. Rather than relisting every remote session from the Claude Compliance API each hour, can I ask for only those with new activity?

**A:** Yes. Remote sessions are the ones that run in the cloud, and their list endpoint supports polling when you combine `order_by=updated_at` with a lower bound, either `updated_at.gte` or `updated_at.gt`:

```text
GET /v1/compliance/apps/sessions/remote?order_by=updated_at&updated_at.gte={timestamp}
```

Send the timestamp in RFC 3339 format with an explicit UTC offset. Three rules apply. The lower bound is required. On the first page, it can be at most 30 days in the past. And `organization_ids[]` is the only other filter that you may add, which rules out `project_ids[]` and `user_ids[]`. Breaking any rule returns a 400 `invalid_request_error`.